**Decision guide: where a Claude Office add-in setting belongs**

The `claude-for-msft-365-install` plugin describes three places for add-in config: manifest params, per-user extension attributes (values written on an Entra user and read from the ID token), and the response of a bootstrap endpoint, which the admin hosts to serve dynamic config.

**Is the key one of the eight on Anthropic's Entra app?** They are `gateway_token`, `gateway_url`, `gcp_project_id`, `gcp_region`, `google_client_id`, `google_client_secret`, `aws_role_arn` and `aws_region`. These can be set as extension attributes. No other attribute produces an `extn.*` claim from Anthropic's app, so anything else written on the user never arrives.

**Does another setting vary per user on Anthropic's app?** Put it in a bootstrap response. That covers `azure_api_key`, `disabled_features`, `available_models`, `inference_headers`, `gateway_api_format` and the `otlp_*` telemetry keys. The `bootstrap_url` is a single manifest value shared by everyone, and the endpoint distinguishes users by the Entra token it validates.

**Is the add-in on your own Entra app (`graph_client_id`)?** Any config key can then be delivered as a directory extension registered on that app, with six exceptions that the add-in reads only from the manifest: `entra_sso`, `graph_client_id`, `graph_cloud`, `entra_scope`, `gateway_auth_source` and `allow_1p`.

**Is the value longer than 256 characters?** Extension attribute values are capped at 256 characters, and the cap also holds on your own app. A longer value, such as most `access_policies` arrays, goes in the manifest or a bootstrap response.

**Is the key set in more than one place?** An extension attribute overrides a manifest param, and a bootstrap response overrides both.